**Setting the AWS region for `ant messages create`**

*Quick smoke test from a terminal. Where does the Bedrock region go when I use the `ant` CLI?*

Put it in the `ANTHROPIC_BEDROCK_REGION` environment variable. To call Claude through the US regional endpoint on Amazon Bedrock's `bedrock-runtime`, combine that variable with a model ID that starts with `us.`:

```bash
ANTHROPIC_BEDROCK_REGION=us-west-2 ant messages create \
  --model us.anthropic.claude-opus-5-6 \
  --max-tokens 1024 \
  --message '{role: user, content: "Hello, world"}'
```

The region has to be one that the prefix covers, and `us-west-2` is covered by `us.`. Changing the model to `global.anthropic.claude-opus-5-6` sends the same test to the global endpoint. Be careful when substituting an older model: those numbered 4.6 or lower need an earlier API version, since they don't support `2026-10-21` on Bedrock and can return a 400 error.